**One self-hosted design, two clouds, different sign-ins**

A company that uses Claude through both AWS and Google Cloud can keep Managed Agents (beta) tool execution on its own machines with either provider. Each provider expects its own kind of credential from the worker that runs those tools. Google Cloud credentials authenticate it on Claude Models on Google Cloud (Anthropic managed), while Claude Platform on AWS takes IAM (SigV4) or an AWS-Console-generated API key. An environment key made in the Console fails in both places. The feature in question is the self-hosted sandbox, an environment with `config.type: "self_hosted"`.